**Our router picks effort per turn. Could that explain poor cache numbers?**

*We classify each user turn and set top-level effort accordingly, sometimes `thinking.type` too. Cache hits fell. I thought only prompt text mattered.*

Those settings matter as well. On the Claude API, both `thinking.type` and the top-level effort are part of the prompt that gets cached, so changing either can make cached content stop matching.

Choose both when the conversation begins and hold them fixed to its end. Your router can still vary effort: per-message effort changes it partway through a conversation and keeps the cache. Move the per-turn decision there, and take `thinking.type` out of the router's control so that it stays the same for the whole conversation.